Having just downloaded the latest release archive, an engineer on a utility company's outage-reporting agent figures she can use its chart to push a small settings edit to Kubernetes.

For self-hosted Claude Managed Agents, a settings change must come from the archive of the release that is installed, not a newer one. Unless the values set `image.tag` or `image.reference`, the Helm chart deploys its own release's image. A newer archive can therefore upgrade the servers and the database without the backup that an upgrade calls for.

From the top directory of the installed release's archive, she runs:

```bash
helm upgrade cma-server kubernetes/server/chart --namespace cma-server --wait
```

She adds every values file and every `--set` value that the servers use now, because Helm can drop any that are left out. Restarting the servers and checking the rollout come next.